The `<variables>` block is the required output format for a test case in the Claude Cookbook's Python notebook on synthetic test data. The meta-prompt, which asks Claude to generate values for a prompt template's placeholders, specifies one tagged block per variable, with the full, complete value inside that variable's tags. For a template with variables `animal` and `topic`, the shape is:

```
<variables>
<animal>
[a full, complete, value for the variable "animal"]
</animal>
<topic>
[a full, complete, value for the variable "topic"]
</topic>
</variables>
```